`RequireTls` and `S3DeliversInventoryReports` are statements in the bucket policy of the Enterprise Frontier Safeguards (EFS) Terraform setup file for Amazon S3. `RequireTls` denies `s3:*` to all principals on the bucket and its objects under this condition:

```hcl
Condition = {
  Bool = { "aws:SecureTransport" = "false" }
}
```

`S3DeliversInventoryReports` allows the service `s3.amazonaws.com` to call `s3:PutObject` under `inventory/` and `safeguards-data/inventory/`. That grant holds only when `aws:SourceAccount` is the bucket's account, `aws:SourceArn` matches the bucket's ARN, and `s3:x-amz-acl` is `bucket-owner-full-control`.